A media archivist has the ID of one recording and wants to read and correct the descriptive information stored about it, but she has no idea which event or hub it came from. She does not need either one to build the path. The Videos tag of the Zoom Events API addresses metadata by video ID alone, as the Events reference in the Zoom plugin, a partner-built Claude plugin in Anthropic's knowledge-work-plugins repository, shows:

```
GET   /zoom_events/videos/{videoId}/metadata   getVideoMetadata
PATCH /zoom_events/videos/{videoId}/metadata   updateVideoMetadata
```

With GET she retrieves the metadata for that specific video, and with PATCH she updates it. These are the only two operations under the Videos tag. Both follow the base URL `https://api.zoom.us/v2`, and the exact scopes for each are on its API Hub operation page.